Set in the `provider "anthropic"` block, `platform` decides which cloud platform the Anthropic Terraform provider manages resources on. It takes `"aws"` for Claude Platform on AWS, `"google_cloud"` for Claude Models on Google Cloud (Anthropic managed), and `"bedrock"` for Claude Managed Agents on Amazon Bedrock. Each value brings its own set of required companion arguments. For the full argument list, open the provider's Terraform Registry page at `registry.terraform.io/providers/anthropics/anthropic`.

```hcl
provider "anthropic" {
  platform             = "google_cloud"
  google_cloud_project = "my-project-id"
  workspace_id         = "wrkspc_01AbCdEf23GhIj"
}
```